The checkpoint attached to an inclusion proof is not necessarily the one your verifier already holds for the Access Transparency transparency log (beta, Compliance API). An inclusion proof ties an event to a checkpoint's root hash, so a different checkpoint must itself be validated first. Check its origin line, verify its signatures, and link it into your history using a consistency proof. Verify events against it only after those three checks.